A research nurse has gathered a signature form for adults, an agreement form for minors, a web page explaining the study, a telephone script and a Spanish translation. She is unsure which of these the protocol needs to mention.

All of them belong in Section 10.1.1.1, Consent/assent and Other Informational Documents Provided to participants, of the NIH/FDA clinical protocol template in Anthropic's anthropics/healthcare clinical-trial-protocol skill. That part should demonstrate that the consent form contains all required regulatory elements and list all consent and/or assent documents submitted with the protocol, including forms, printed or web-based materials, phone scripts and any other related material. If needed, it also describes special materials such as Braille, another language or audio recording. The template's example text ends with "The following consent materials are submitted with this protocol <insert list>," where she enters her list.